Ratios and growth rates interest Malik less than corporate upheaval. He looks for companies where something has just changed, and he wants a checklist of such events. The special situation screen in the idea-generation skill, part of Anthropic's anthropics/financial-services repository, covers five categories. The first is recent IPOs or SPACs (special purpose acquisition companies) with lockup expirations, the dates when restrictions on selling shares end. The second is spin-offs in the last 12 months. The other three are companies emerging from restructuring, activist involvement, and management changes at underperforming companies. The skill has Claude run screens based on the style the user names, so Malik would choose special situation when asked. Any company that turns up is a candidate that, according to the skill, still needs fundamental work.